`ClaudeOrganizationSettingsUpdated` is an activity object returned by the Claude Compliance API endpoint `GET /v1/compliance/activities`, which lists compliance activities for the authenticated tenant. The object carries an `updates` array. Each entry in that array describes one organization setting that changed: `type` names the setting, `previous_value` reports what it was before, and `current_value` reports what it became. Both value fields are optional and can be null.

```json
{
  "type": "product_feedback_enabled",
  "previous_value": null,
  "current_value": true
}
```